**Code review: a cleanup script for the Claude Files API (TypeScript)**

The change adds a script that removes draft uploads from the Claude Files API, the service that stores files for reference by `file_id` in Messages API requests. It targets the Anthropic TypeScript SDK 0.119.0 or later and sends no beta header. The submitted version was:

```typescript
for await (const f of client.files.list()) {
  const meta = await client.files.retrieveMetadata(f.id);
  if (meta.filename.startsWith("draft-")) {
    await client.files.delete(f.id);
  }
}
```

**Comment 1: the loop form is right.** `client.files.list()` is iterated asynchronously, and `for await` is the way to consume it.

**Comment 2: the metadata call is redundant.** Every object that the listing yields already carries `id`, `filename` and `size_bytes`. The filename test can read `f.filename` directly.

**Comment 3: the delete call is right, and the script has a purpose.** `client.files.delete` takes the file ID, and `f.id` supplies it. A file persists until it is deleted or until its optional expiry, so drafts uploaded with no expiry stay in storage unless something deletes them.

**Comment 4: log what is being removed.** Collecting the matches first lets the script print them before it deletes anything. The revised version is:

```typescript
import Anthropic from "@anthropic-ai/sdk";

const client = new Anthropic();

const draftIds: string[] = [];
for await (const f of client.files.list()) {
  if (f.filename.startsWith("draft-")) {
    console.log(`${f.id}: ${f.filename} (${f.size_bytes} bytes)`);
    draftIds.push(f.id);
  }
}

for (const id of draftIds) {
  await client.files.delete(id);
}
```